**I already have the URL of the PDF**

*I have a link to a PDF report and want Claude to read all of it. I figured web search was the tool for anything online.*

Web search has a different job. The web search tool searches the web for information beyond Claude's knowledge cutoff and provides cited sources, so it fits questions where the material still has to be found. The web fetch tool fits your case, because it retrieves the full content of specified webpages and PDF documents.

Both `web_search` and `web_fetch` are server tools in the Claude API. They run on Anthropic's infrastructure, and your application needs no handler code for either one.